**Late answers and late execution after a close**

Two outcomes can look contradictory in Claude Managed Agents (beta) with async tools. First, an answer is sent, the thread passes through `running` back to idle, and the call is unaffected. Second, in a self-hosted sandbox, a worker runs a call that already has an error result from the server, for example on its next claim of the session. Both are possible for a call that the server closed. An answer to it has no effect, and in a self-hosted sandbox it shouldn't be counted on to block an action.